**Q: "Configuration" vs. "combination" in a measured Claude API latency search: same thing?**

They name different things and belong to different stages. A configuration is one setting of three choices taken together: the model, the effort level and thinking. The sweep of model x effort x thinking produces configurations, and changing any one of the three gives a new one.

A combination is a set of the other changes, the ones outside that sweep, switched on together. Each of those changes is first measured once. Combinations of them are then tried on the best configurations from the sweep. So if you change only the effort level, you have a new configuration. If you keep model, effort and thinking fixed and turn on two of the other changes at once, you are testing a combination.